Hand-editing JSON late in the evening, Olu worries that he left a stray comma in his plugin's `.claude-plugin/plugin.json` manifest. His usual habit is to reread every file line by line before pushing to GitHub.

Claude Code has a command for this check. `claude plugin validate` examines a plugin folder on the local machine and catches syntax and schema errors before a push. For a plugin folder named `expense-reports`, Olu runs:

```bash
claude plugin validate ./expense-reports
```

When the manifest and the component files parse, the command prints `✔ Validation passed`. When they don't, it names the field to fix, which tells Olu where to edit. The command covers syntax and schema only. Checks specific to Anthropic's directory, such as those for the README, license, and name, run in the developer portal.